**Q: What decides whether a member's course lands in our Claude Academy Org report?**

Two things: the learner must be a current member of your organization, and the course must count toward it. Attribution is set at the moment the course first enters the learner's Academy history. That can happen by enrolling on Academy or by importing history from Skilljar (Anthropic's old course site, anthropic.skilljar.com), and the earlier of the two events is the one that matters. Whichever organization the learner was signed in with at that moment gets the course. The exception is a later move: if the learner moves the course, it counts toward the organization it was moved to.